A genealogy website runs a Claude agent that traces a family line through old records, and subscribers close the tab before it finishes. The developer wants it quicker and has to decide what to give up in exchange.

Claude Platform offers two routes. The first is a prompting change: tell the agent that time matters, and show it the elapsed time on every request. That cuts both time and cost, but it can lose a few points of score. In Anthropic's measurement, a Claude Opus 5.5 agent at `medium` effort scored 4.1 points lower on average on DRACO research tasks.

The second route spends money instead. Fast mode, set with `speed: "fast"` on Claude Fable 5.2 or Claude Opus 5.5, gives up to 2.5x higher output tokens per second at twice the standard token prices. Switching speed mid-conversation misses the prompt cache.